**How Claude Code protects unpushed commits when deleting a background session**

Commits that live only in a background session's worktree would disappear along with that worktree, so Claude Code declines the deletion when it can't confirm they are saved elsewhere. In agent view, which shows each session as a row, the row displays `not removed` and the reason. At the shell, on v2.1.268 or later, you see the worktree path, then the count, branch and summary of the commits, or `The worktree has unpushed commits` when they can't be summarized. That shell output comes from `claude rm` and begins with `kept <id> — its worktree is still at <path>`.